A board-game publisher summarizes playtest feedback from a workspace set to zero data retention (ZDR). Summaries work on Claude Opus 5.5, and the developer wants to know which newer model can be swapped in without touching that setting.

Claude Sonnet 5.6 can, because like Claude Opus 5.5 it has no data-retention requirement. Claude Opus 5.6 is different. Under ZDR, or any retention below 30 days, the Claude API answers it with `400 invalid_request_error` ("In order to access this model, your organization or workspace must have data retention enabled."), unless Anthropic has authorized the organization to use this model with ZDR. Using Claude Opus 5.6 thus means either having 30-day retention in place or holding that authorization. A publisher calling it through a cloud platform may need to turn 30-day retention on there.